**Q: If I put a connector tool in `permissions.allow` for Claude Desktop on 3P, does that wipe out my ask and deny rules for it?**

No. Naming a connector tool in `permissions.allow` in Claude Code managed settings removes the Auto mode classifier's review of it, but a `permissions.ask` or `permissions.deny` rule for the same tool still applies. There is a second kind of "ask" to protect: the tool's `toolPolicy` in `managedMcpServers`. For a `toolPolicy` of `"ask"` to go on asking, leave `parentSettingsBehavior` set to `"merge"` in that managed-settings file:

```json
{
  "parentSettingsBehavior": "merge",
  "permissions": {
    "allow": ["mcp__tickets__create_ticket"]
  }
}
```

Because the allow rule skips classifier review whatever the call's arguments, keep destructive tools off the list.